An early-stage founder planning her day in San Francisco wanted to prioritize sessions taught by Anthropic's own staff. She needed to know which ones those were and when they ran.

The agenda for Code with Claude: Extended San Francisco, on May 7, 2026, listed a community general session from 9:30AM to 9:45AM Pacific Time, led by Boris Cherny, Anthropic's Head of Claude Code. Its Anthropic-led workshops included these three. "How we Claude Code," with Thariq Shihipar, was scheduled for 10:00AM to 10:45AM. "Ship your first Managed Agent," with Gagan Bhat, was set for 11:00AM to 11:45AM. "Agents that remember," with Tina Vachovsky, was listed for 12:00PM to 12:45PM. None of these four slots overlapped, so the founder could plan to attend all of them in order.